**Code review: a nightly job that borrows a personal admin sign-in**

The pull request adds a scheduled job that manages workspaces in our Claude Console organization. The job runs on a platform that has an identity provider. Its setup instructions ask an admin to run this once on the job's host and save the variable for later runs:

```bash
unset ANTHROPIC_API_KEY
ant auth login --profile admin --admin
export ANTHROPIC_AUTH_TOKEN=$(ant auth print-credentials \
  --profile admin --access-token)
```

**Comment 1: wrong route for this caller.** The `ant` CLI sign-in is the path for a person at a terminal. It requires that person to hold the admin role and to run the latest CLI version. An automated job whose platform has an identity provider should get its `org:admin` token through Workload Identity Federation (WIF). To enable that, an admin creates a federation rule that grants the `org:admin` scope.

**Comment 2: the saved value will expire.** A token placed in `ANTHROPIC_AUTH_TOKEN` is short-lived and is never renewed there. Once requests come back with 401, the `export` has to be rerun, and if that fails to clear them, the original `ant auth login` command must be repeated before exporting again.

**Comment 3: the reach is wider than the author assumes.** A usual sign-in works in one workspace, but an admin sign-in can change things throughout the organization. The login also makes `admin` the CLI's active profile. `unset` and `export` stay inside the shell that ran them, yet the active profile is shared with the other shells. Until someone switches back, clients there that use the active profile, such as the `ant` CLI, can run as an admin.

**Requested change:** remove the personal sign-in and use WIF.